"The operational record and the financial record are the same record" is how one Claude marketplace listing describes the effect of keeping an e-commerce business in a single system. Accounting, purchasing, EDI (electronic data interchange), fulfillment and multi-warehouse inventory sit there together with orders that come from retail, wholesale, marketplaces and Shopify. The product making this claim is Fulfil, an enterprise resource planning (ERP) system for growing e-commerce brands.